**Say I use some unprofessional language in a claude-code-action issue. What's the mildest formal response I could get from the community leaders?**

The lowest of the four enforcement levels in the Code of Conduct of Anthropic's anthropics/claude-code-action repository is called Correction. It applies to the use of inappropriate language or other behavior deemed unprofessional or unwelcome in the community. At this level, community leaders send a written warning in private. That message clarifies the nature of the violation and explains why the behavior was inappropriate. Although the warning itself is private, the leaders may also request a public apology.